Whether a given Meeting SDK method can be reached from the C++ wrapper, the Blueprint wrapper, or both is a question a developer embedding Zoom meetings in an Unreal project can look up directly. Method availability across those wrappers is spelled out explicitly, alongside a listing of many wrapper interfaces and controllers, in Zoom's Unreal Meeting SDK API reference. That description comes from the Zoom Claude plugin's Unreal Reference Map, in anthropics/knowledge-work-plugins.